# Reference: four things that break when a model is retired in Claude Managed Agents

A retired model affects Claude Managed Agents (beta) resources in different ways, depending on how each one depends on it. The service performs no automatic upgrade, so each repair below is yours to finish ahead of the date published on the Model deprecations page. On Amazon Bedrock, some of these details don't apply as written.

**1. An agent that uses the model directly.** This includes using it as the main model or as the advisor model, the second model that the agent consults. Session creation with that agent version comes back with a 400 error. Update the agent and send again the model settings that you want to retain, because the update resets those it omits. Callers that pin an agent version at session creation must pin the new version.

**2. An agent that appears in another agent's list.** Here the failure shows up one level higher: creating a session with the listing agent returns a 400 error. Order matters. The listed agent is updated first, and the listing agent second, so that its list points at the new version.

**3. A session that already exists.** When the session's agent runs on the retired model, every new turn fails, and the client receives a `session.error` event whose type is `model_request_failed_error`. A session's model can't be changed after creation, so the remedy is a new session with the updated agent.

**4. A scheduled deployment.** Its next scheduled run fails, and from then on it no longer starts sessions. Move the deployment to the new agent version.

| Dependent | Signal |
| --- | --- |
| Agent (model or advisor) | 400 on session creation |
| Listed agent | 400 on session creation with the listing agent |
| Existing session | `model_request_failed_error` |
| Scheduled deployment | Failed run, then no more sessions |